From first draft to archive, a legal response template passes through seven stages: creation, review and approval by the legal team, publication to the template library with metadata, use, feedback, update and retirement. At the last stage, templates that no longer apply are archived. This sequence is the Template Lifecycle laid out in the legal-response skill, the part of Anthropic's Legal Productivity Plugin invoked with `/legal-response` to generate replies to common legal inquiries.